Recent usage can take about 2 hours to show up in the spend figure for Claude Platform on AWS, a figure calculated at list prices. During that lag, requests may keep succeeding even though usage has passed your own spend limit or the monthly cap of your usage tier. The amount above the limit or cap is charged like other usage, and it is known as the overshoot.